**Including off-viewport elements, or only interactive ones, in a page read**

A page read in the Claude Messages API's browser toolset covers every visible element when no filter is given. Off-viewport elements are added by asking for `"all"`, while `"interactive"` restricts the tree to interactive elements only. These two strings are the values of the type `BrowserReadPageFilter`, passed through the `filter` field of the `read_page` tool. This input adds the off-viewport elements:

```json
{
  "filter": "all"
}
```